Consider an agent deep into a long-running session with far more accumulated findings than the present step requires. Placing all of them in the context at the start could overwhelm the context window. Recording them in files and reading them back on demand keeps attention on the task at hand. The name for that approach is just-in-time context retrieval, and Claude 4 and later models can follow it with the Claude API memory tool.